**Why `diff` and `telemetry` are missing from the marketplace**

Someone searching the marketplace of the anthropics/claude-code repository for `diff`, `telemetry` or `easel` will find no listing for them. These are mods, Claude Code plugins driven by a hooks module, and they already come built into Claude Code. According to the mods README, the copies a user already has in Claude Code are the ones that count. The absence from the marketplace applies to all seven plugins published in the repository's `mods/` folder.